**Fields of a `resource` block (Claude Agent SDK custom tools)**

A resource block in a Claude Agent SDK custom tool result sets `type` to `"resource"` and nests its details in a `resource` object:

| Field | Meaning |
| :- | :- |
| `resource.uri` | Identifier for the content, in any URI scheme |
| `resource.text` | The content, when it is text |
| `resource.blob` | The content base64-encoded, when it is binary |
| `resource.mimeType` | Optional |

Provide `text` or `blob`, never both. Only TypeScript supports `blob`: the Python SDK drops binary resources from the tool result and logs a warning.